**Placing deny rules on Bedrock, Agent Platform and Claude Tag runners**

When a Claude Code self-hosted runner routes model requests to Amazon Bedrock or Google Cloud's Agent Platform, or serves Claude Tag channel sessions, those sessions never receive server-managed settings. Deny rules for the tools of Claude Code Remote, the MCP server Anthropic's control plane attaches, have no effect on them from there. Other runners in this public beta (Team and Enterprise plans) can take the rules from server-managed settings and stay unmodified, or read them from the runner's own file. For the excepted runners, the rules belong in `~/.claude/settings.json` on the runner.